A municipal library's contractor demoed a catalog-cleanup helper with Claude Opus 5.6 on Microsoft Foundry (hosted on Anthropic), where it clicked through a desktop cataloging client. Then she learned that the library's deployment is the Azure-hosted Foundry option.

The two are listed separately for the computer use tool, Claude's screenshot, mouse and keyboard control. Microsoft Foundry (hosted on Azure) has the shortest model list of any platform. Seven models are available there through the Messages API: Claude Opus 5.5, Claude Opus 5, Claude Opus 4.8, Claude Sonnet 5.6, Claude Sonnet 5.5, Claude Sonnet 5 and Claude Haiku 5.5. It lists no Claude Fable model, no Claude Mythos model and not Claude Opus 5.6, all of which Microsoft Foundry (hosted on Anthropic) does list.

She can retest with one of the seven, such as Claude Opus 5.5, or ask the library about the Anthropic-hosted option to keep Claude Opus 5.6.